**`url` and `title` on the `Artifact` tool (TypeScript Agent SDK)**

`url` and `title` are optional publish fields of the `Artifact` tool, which publishes a local `.html` or `.md` file as a hosted page. Setting `url` points the publish at an existing artifact, which is updated in place, so no new artifact is created. Setting `title` names the page in the browser tab and in the gallery when the HTML file has no `<title>` tag.

```json
{ "file_path": "dashboard.html", "title": "Weekly metrics" }
```

The tool is off by default in Agent SDK sessions, and sessions authenticated with an API key cannot publish.